Saying "skip for now" is one of three ways to respond to a document request while setting up Anthropic's ai-governance-legal plugin (claude-for-legal repository); pasting the contents and sharing a file path are the others. Skipping leaves a flagged gap in the practice profile, the configuration that setup writes, which the user can complete afterward. For document requests and for questions needing a typed answer, the `cold-start-interview` skill instructs Claude to state what is needed and then actually wait.